The Managed Agents API is how memory stores, the persistent cross-session memory of Claude Managed Agents, are offered. Four platforms provide them: the Claude API, Amazon Bedrock, Claude Platform on AWS, and Claude Models on Google Cloud (Anthropic managed). On each one the status is beta and the model coverage is all models. Details differ by platform: Amazon Bedrock uses a different beta header and service-run memory tools, while Claude Platform on AWS and the Anthropic-managed Google Cloud offering exclude sessions on self-hosted environments.